**The Linear GraphQL API endpoint and headers**

`POST https://api.linear.app/graphql` is the single endpoint of the Linear GraphQL API, according to the API reference of the linear-api skill, part of the Linear plugin in the anthropics/claude-tag-plugins GitHub repository. Requests carry `Content-Type: application/json`. The `Authorization` header depends on the credential: a personal API key is sent as is, with no "Bearer" prefix, while an OAuth2 token is sent as `Authorization: Bearer <token>`.

```
Authorization: ${LINEAR_API_KEY}       # personal API key — NO "Bearer" prefix
Content-Type: application/json
```